A community radio station sorts listener song requests by genre, and its developer wants Claude to skip any reasoning for such a small job. He plans one shared setting for every model the station might try.

On the Messages API, that plan depends on the model. Thinking, the step in which Claude works through a problem before answering, is on by default. This setting switches it off:

```json
"thinking": {"type": "disabled"}
```

It does so only on models that accept the `"disabled"` value, so it cannot be treated as a universal off switch. The developer should confirm that each model he selects accepts it before relying on it.

The opposite case exists too. Where thinking is off by default, a request that needs it has to set the `thinking` parameter to turn it on.